**Q: I was going to treat `last_sync_ended_at` as the time of our plugin marketplace's last successful sync. Safe to do?**

No, because the timestamp does not depend on success. In the Anthropic Terraform provider's `anthropic_beta_plugin_marketplace` data source, `last_sync_ended_at` is the RFC 3339 time at which the most recent synchronization attempt to finish did so, whatever its outcome. A failed attempt counts as well. The separate `sync_status` attribute reports the outcome of the most recent synchronization.

A non-null value also doesn't prove that a synchronization ever ran. For a repository plugin marketplace that no synchronization has run on yet, the attribute holds the time the marketplace was created. It is null for a marketplace that is not synchronized from a repository.